**Q:** This one has me puzzled. Claude Code is editing my repo happily with the Bash sandbox on, but when Claude tried to set my git username, the command failed. The file is inside my project, so why can't it write there?

**A:** The command below writes to `.git/config`, one of the configuration files that sandboxed writes can fail on, even inside your working directories:

```bash
git config user.name "Your Name"
```

Claude Code's Bash sandbox, in which the operating system limits where Claude's shell commands can write, can also refuse writes to `.claude` settings files, `.mcp.json`, `.git/hooks`, `.zshrc`, `.vscode`, `.idea`, and most of `~/.claude`. Edit these configuration files yourself, outside Claude Code. For the username, that means running the command on your own rather than having Claude run it.